**I've heard the Zebra BI plugin lists six skills. Is that right, and what are they called?**

That's correct. The Claude marketplace listing for Zebra BI names six skills alongside the Zebra BI MCP connector:

1. `chart-from-data`
2. `data-source`
3. `data-story`
4. `excel-visual`
5. `story-artifact`
6. `story-brand`

Roughly, they cover drawing a chart or table from business figures, resolving and remembering a dataset, telling a data story in the conversation, visualising data selected in Excel, turning a story into a shareable Claude artifact page, and setting the brand and voice that stories use.